**Q: We already reviewed and approved raw API body logging for Claude Code's OpenTelemetry export. That covers the tool logging flags too, right? Our teams use Code Mode.**

Not in Code Mode. Enabling `OTEL_LOG_RAW_API_BODIES`, which logs raw Messages API request and response bodies, generally implies consent to everything the other `OTEL_LOG_*` content flags would reveal. Code Mode needs extra care, though. There, code can read output without returning it to Claude. If either `OTEL_LOG_TOOL_CONTENT` or `OTEL_LOG_TOOL_DETAILS` is set, your telemetry backend can receive that output.

Give each of those two variables its own review, apart from the decision about raw bodies. `OTEL_LOG_TOOL_CONTENT=1` adds tool content to trace spans, and `OTEL_LOG_TOOL_DETAILS=1` adds tool input arguments and parameters. Neither kind of data is logged by default.